**Something surprised me with Claude Tag: Claude started following our public incident channel, and nobody told it to. I thought it only watched channels on request?**

That was the earlier behavior. The Claude Code 2.1.273 release (September 15, 2026) included a change to Claude Tag under which Claude started watching related public channels on its own. Previously it had done so only when asked.

An incident channel that a conversation depends on was the very example Anthropic gave for the change, so what you saw fits it. Two qualifiers define the scope: the channels were public ones, and they were related, in the way an incident channel relates to a conversation relying on it.